The assertion JWT in Workload Identity Federation on Claude Platform is the identity provider token that a workload submits in the `assertion` field of `POST /v1/oauth/token`. Anthropic rejects it in any of these cases: it is larger than 16 KiB, it has no `sub` claim, or its header has no `kid` (key ID) matching a key in the issuer's JSON Web Key Set (JWKS). A token that omits `kid` entirely falls under the last case.